Elena, an event planner, has been working with Claude in one long thread about a spring conference since last week. This morning her admin hooked up Notion. A coworker who opened a fresh thread gets answers drawn from the vendor database, but Claude in Elena's thread has not used it.

The difference comes from how Claude Tag treats threads. New threads pick up the Notion connector on their own. In an existing thread, the user has to ask Claude to use the service by name. Elena can keep her conversation going and write something like:

```text
@Claude use Notion to find the caterers in our vendor database.
```

She could also start a new thread. Either way, the channel must be one where the Notion connector is on, and the vendor database must be shared with Claude's Notion integration.